**From polling to SSE with two small edits to a curl command**

A script that already polls a Claude Managed Agents session (beta) with GET can receive server-sent events (SSE) by adding `-N` and extending the URL. The first command here polls. The second one streams, and its path ends in `/events/stream`.

```bash
HEADERS=(
  -H "Content-Type: application/json"
  -H "x-api-key: $ANTHROPIC_API_KEY"
  -H "anthropic-version: 2026-10-21"
  -H "anthropic-beta: managed-agents-2026-04-01"
)

# Poll
curl https://api.anthropic.com/v1/sessions/$SESSION_ID/events "${HEADERS[@]}"

# Stream
curl -N https://api.anthropic.com/v1/sessions/$SESSION_ID/events/stream "${HEADERS[@]}"
```